**Welcome note for a new teammate: where custom skills live in Managed Agents (Python)**

Hi Tomás,

You asked yesterday why you could not find the skill upload in our agent setup code. Getting a custom skill into a Managed Agents agent involves two APIs, and that file touches only one of them.

The first is the Claude Platform Skills API under `/v1/skills`, which manages a skill and its versions. A new skill is made with Create Skill, `POST /v1/skills`, and that path has no ID in it. A new version of a skill we already have is made with Create Version, `POST /v1/skills/{id}/versions`, where `{id}` names that skill. Those are the API's only two `POST` calls.

The second is the agent definition. A skill is attached through the `skills` array of `agents.create()`, found in the Python SDK under `client.beta`, and the entry refers to the skill by its Skills API ID:

```python
agent = client.beta.agents.create(
    name="Reporting Agent",
    model="claude-opus-5-6",
    system="You prepare weekly sales reports.",
    skills=[
        {"type": "custom", "skill_id": "skill_abc123"},
    ]
)
```

Notice that this entry has no `version`. The field is optional and defaults to `"latest"`. To hold the agent to one version, add `version` with a specific version number.

When you need to look something up, remember that there are two list calls with different reach. `GET /v1/skills` lists skills. `GET /v1/skills/{id}/versions` lists the versions of a single skill, and it is the one to run before choosing a number to pin. You can then fetch your candidate with `GET /v1/skills/{id}/versions/{version}`.

See you at standup,
Hana